**Setting `ANTHROPIC_IDENTITY_TOKEN_FILE` in GitHub Actions is enough, right? The file gets filled in for me?**

No, your workflow writes it. With Workload Identity Federation (WIF), the Claude API accepts an access token obtained by exchanging GitHub's OIDC identity token, and GitHub issues that token only to jobs that request it. Grant the permission first:

```yaml
permissions:
  id-token: write
  contents: read
```

Then add a step ahead of your script that fetches the token and saves it at the path the variable names:

```yaml
- name: Fetch GitHub OIDC token
  run: |
    curl -sS -H "Authorization: Bearer $ACTIONS_ID_TOKEN_REQUEST_TOKEN" \
      "$ACTIONS_ID_TOKEN_REQUEST_URL&audience=https://api.anthropic.com" \
      | jq -r .value > "$ANTHROPIC_IDENTITY_TOKEN_FILE"
```

The runner exposes both `ACTIONS_ID_TOKEN_REQUEST_*` variables inside the job, and `jq` pulls the JWT out of the response's `value` field.